Moving a workspace from legacy zero data retention (Legacy ZDR) to your own encryption key on Claude Platform involves a retention change, the key itself, and an agreement. The workspace goes to **Standard data retention**, the key gets attached, and the data retention terms get accepted. All three happen at one point in the customer-managed encryption key (CMEK) setup page you choose: its attach step.